**The Tunnels API and the Admin API tunnel endpoints**

The Claude Tunnels API, with endpoints such as `/v1/tunnels/{tunnel_id}/archive` for archiving an MCP tunnel, supersedes the Admin API endpoints at `/v1/organizations/tunnels`. Those superseded endpoints remain available during a migration window. The Tunnels API is in research preview, requires the `anthropic-beta: mcp-tunnels-2026-06-22` header and may change without a deprecation period.